**Can the documented MCP tunnel Compose files be used without a security review?**

If your organization has security requirements for what runs on its hosts, meeting them is your job as the deploying engineer of a Claude Enterprise MCP tunnel. Compare the documented Docker Compose setup with those requirements and change it where they call for something different. Anthropic supplies that setup as a reference deployment, a starting set of files whose adaptation it leaves to the person who installs the tunnel stack.